**Are the thinking field names the same in every Claude SDK?**

*Polyglot team migrating to Claude Opus 5.6. What do we grep for?*

The names vary by language. These are the spellings that differ from the JSON and Python names:

| Field | Other spellings |
|---|---|
| `thinking` | `Thinking` in C# and Go |
| `display` | `display_` in Ruby; `Display` in C# and Go |
| `max_tokens` | `maxTokens` in Java and PHP; `MaxTokens` in C# and Go |
| `budget_tokens` | `budgetTokens` in Java and PHP; `BudgetTokens` in C# and Go |

The last row is the one to remove, because Claude Opus 5.6 rejects thinking budgets with a 400 error and uses effort levels instead. The `display` field requests summaries in `thinking` blocks, and thinking tokens count toward `max_tokens`.